**inventory-planner: projecting stockout dates**

The inventory-planner skill in Anthropic's Small Business plugin projects a stockout date by dividing stock on hand by the higher of two daily sales velocities, the 7-day rate and the 28-day rate. It picks the higher figure because "Being early is cheap; being late loses the sale." The skill never states a stockout date for an item that lacks a reliable velocity. New items with two weeks of history, and items whose sales were interrupted, are flagged by name as "not enough history."